**Q: If attackers get the same coding agents we do, what does Anthropic think defenders should do about it?**

Build security in from the start. Anthropic's 2026 Agentic Coding Trends Report predicts that threat actors will scale their attacks, because agents are a dual-use technology, one that benefits offensive uses as well as defensive ones. To defend against that, the report says it will become more important for engineers to build in security from the beginning. Its conclusion is that "the balance favors prepared organizations." Teams that use agentic tools to bake security in from the start will, in Anthropic's view, be better positioned to defend against adversaries using the same technology.